**`SESSION_COUNT_LIMIT` and `SESSION_PIN_INVALID_FORMAT`**

`SESSION_COUNT_LIMIT` is error 1004 in the Zoom Cobrowse SDK, and it corresponds to the limit of 1 active session per browser. `SESSION_PIN_INVALID_FORMAT` is error 1008, tied to the PIN code length limit of 10 characters maximum. The PIN is the code a customer gives an agent so the agent can join the co-browsing session. The `zoom-cobrowse-sdk` skill in the partner-built Zoom plugin (anthropics/knowledge-work-plugins) documents both limits and their error codes.